The data warehouse at a garden seed supplier is loaded by an orchestrator that launches one throwaway container per hour of data and reruns any that fail. A developer adding Claude organization events to it has nowhere convenient to remember a position, but each container is told its start and end time.

Window polling of the Compliance API Activity Feed matches this design. Each run queries a time range, with `created_at.gte` as the lower bound and `created_at.lt` as the upper bound:

```bash
curl --fail-with-body -sS -G \
  "https://api.anthropic.com/v1/compliance/activities" \
  -H "x-api-key: $ANTHROPIC_COMPLIANCE_ACCESS_KEY" \
  -H "anthropic-version: 2026-10-21" \
  --data-urlencode "created_at.gte=2026-04-20T07:00:00Z" \
  --data-urlencode "created_at.lt=2026-04-20T08:00:00Z" \
  --data-urlencode "limit=5000"
```

The pattern suits fixed schedules and stateless workers, on condition that replayed or overlapping windows are tolerable, which deduplicating on the activity `id` makes possible. Keep `created_at.lt` at least 1 minute in the past; Security posture activities can take longer to become queryable.